A short workspace path is what the Zoom plugin's setup guide prefers for Android builds of a Zoom Video SDK React Native app on Windows. Its example is `C:\temp\rn-video-sdk-example`. According to the guide, deeply nested paths can trigger native CMake/Gradle instability, for example in reanimated build trees and as repeated `build.ninja` regeneration. The Zoom plugin is a partner-built plugin in Anthropic's knowledge-work-plugins GitHub repository.